**Hiring decisions from conversations and signals**

"Faster, better hiring decisions" is the result that one recruiting plugin's Claude marketplace listing promises from combining Claude with the vendor's AI agents. The inputs it names are "every conversation and signal." The claim comes from the entry for Metaview, which invites users to "Use Claude alongside Metaview's AI agents" for this purpose.